"Can my staff stand next to the customer and show them, instead of describing it over the phone?" Kwame runs customer help for a maker of commercial coffee machines, and his company already has a 3D model of the equipment in Unity.

The closest fit is "support walkthrough spaces", one of the Unity scenarios for the Zoom Video SDK in the partner-built Zoom plugin, found in Anthropic's knowledge-work-plugins repository on GitHub. In this scenario an agent and a customer have co-presence, meaning they are there together, in a guided Unity environment.

The plugin adds one design point: scene state is tied to the roles of the session's participants. Scene state is the current condition of the Unity scene. For Kwame's developers, this means the scene is linked to who holds which role in the session, such as the agent who guides and the customer who is guided.